**Creating and listing an organization's telemetry destinations from Go**

One path, /v1/organizations/telemetry_destinations, serves two purposes, and the HTTP verb decides which. A POST adds a telemetry destination to the organization, and a GET lists the destinations. Anthropic's Go SDK (anthropic-sdk-go) wraps the POST as `client.Organization.TelemetryDestinations.New`, whose result is one `*anthropic.TelemetryDestination`. The GET is wrapped as `client.Organization.TelemetryDestinations.List`, whose result is a page of those objects in the `pagination.PageCursor` type.

```go
client.Organization.TelemetryDestinations.New(ctx context.Context, body anthropic.OrganizationTelemetryDestinationNewParams) (*anthropic.TelemetryDestination, error)
client.Organization.TelemetryDestinations.List(ctx context.Context, query anthropic.OrganizationTelemetryDestinationListParams) (*pagination.PageCursor[anthropic.TelemetryDestination], error)
```